`capability_access_all` is an `action` value that can appear on an `organization` grant in the `anthropic_beta_rbac_role_permissions` data source of the public beta Anthropic Terraform provider. It is a blanket capability-access mode that grants every product-feature entitlement with one exception, `inference_hooks_inspection`. A role holds that entitlement only through its own row. The mode also does not grant model-access entitlements.